A bootcamp student launches her first home-made event forwarder and is met by several prompts before any session appears. She ran Claude Code with a custom channel, an MCP server that pushes events into a session, using the flag that the research preview requires for channels outside the allowlist:

```bash
claude --dangerously-load-development-channels server:webhook
```

The dialogs come in a fixed order:

1. **Folder trust** appears if she hasn't trusted this folder or one above it. She picks the option that starts with **Yes**.
2. **Project server consent** appears the first time she starts a session after adding the server to a project-level `.mcp.json`, reporting "New MCP server found in this project: webhook". She selects **Use this MCP server**.
3. **Development channels warning** lists the channels being loaded. **I am using this for local development** continues, and **Exit** quits.